**A dated string in a podcast tool's code**

While tidying the backend of a podcast production service, Mei searches for hard-coded dates and finds `skills-2025-10-02`. It sits in the module that manages the packaged instructions Claude uses for show notes and chapter markers. Her first impulse is to delete the string and see whether anything breaks.

The module is a client of the Skills API, the part of Claude Platform that is served at `/v1/skills`. Migration steps exist specifically for moving from `skills-2025-10-02`, so Mei does not have to experiment. She lists each place where the string appears and each call to `/v1/skills`, then applies the migration steps to that code. A colleague who is adding a new module with no such string only needs the path `/v1/skills` and the current Skills API usage.